**Right now I plan to resend a customer's third-party token every time I start a Claude Managed Agents session for them. Is there a cleaner way?**

Use a vault. In Claude Managed Agents, a vault is a store of per-user credentials for third-party services. You register the customer's credentials once, and from then on you reference the vault by ID when you create a session. Session creation carries that ID, so you don't have to supply the token again for each new session. Because vaults are designed around per-user credentials, they suit products in which each customer has a separate account with the outside service and the agent needs that customer's access.